**Q: Chart flatlines after every deploy, though the deploy queue drains fine. Cause?**

The On-Call Kit's deploy-rollout triage reference, a fictional worked example in anthropics/oncall-kit, covers this pattern under one condition: the metric emits one series per pod and a consumer reads the first series. When that holds, the flatline usually means the consumer is reading a dead pod's last minutes, not the live system. The fix belongs in the query. Aggregate across the series with max or sum, and never index into the series list.